`PreModelSwitch` is the Claude Code hook event that fires before a model switch requested by the user or a client is applied. Its hooks return the same `permissionDecision` field that `PreToolUse` hooks use. `"allow"` lets the switch proceed and `"deny"` cancels it. `"ask"` has the user confirm the switch when running `/model` in an interactive session, and in every other setting Claude Code treats `"ask"` as a refusal.